The harness in the claude-agent-sdk-python verify skill is a shell sandbox for the repository's build scripts. It creates a directory with `mktemp -d`, copies in four scripts, and writes a sample pinned CLI version:

```bash
SB=$(mktemp -d); mkdir -p $SB/stub $SB/home $SB/repo/src/claude_agent_sdk
cp scripts/{download_cli.py,build_wheel.py,update_cli_version.py,_cli_version_validation.py} $SB/repo/scripts/
printf '__cli_version__ = "2.1.208"\n' > $SB/repo/src/claude_agent_sdk/_cli_version.py
```

It then runs `scripts/download_cli.py` under `env -i` with `HOME`, `MARKER` and `CLAUDE_CLI_VERSION` set, and with a `PATH` that begins with the stub directory.